**One conversation's swing does not decide a fix**

After a change to how a Claude API harness builds its history, a single test conversation on Claude Haiku 5.5 may look much better or much worse. Neither outcome justifies keeping or reverting the change. Fixes for preserved thinking, the check that requires replayed `thinking` blocks to match the conversation that produced them, are judged on results across all the test conversations together. That full set, held the same from one measurement to the next, is called the slice.